A student has decided to make Claude Code run a command automatically on an event, but he has an empty settings file and doesn't know how to nest the JSON.

The hooks-patterns reference of the claude-automation-recommender skill (claude-code-setup plugin) shows the shape in its example configuration, shortened here to one entry:

```json
{
  "hooks": {
    "Notification": [
      {
        "matcher": "permission_prompt",
        "hooks": [
          {
            "type": "command",
            "command": "afplay /System/Library/Sounds/Ping.aiff"
          }
        ]
      }
    ]
  }
}
```

The top-level `"hooks"` object is keyed by event name, here `"Notification"`. That key holds an array of entries. Each entry has a `"matcher"`, which filters by notification type, and its own `"hooks"` array of objects with `"type": "command"` and a `"command"` string. The word `"hooks"` therefore appears at two levels. The configuration goes in `.claude/settings.json`.